HIPAA readiness can be enabled by an eligible organization's admin in the Claude Console, but the path is different for a Claude API customer who wants prompts and outputs left unstored at rest. That arrangement, zero data retention (ZDR, in its Legacy form), is obtained by request. On the Claude API the request goes to the Anthropic sales team through `https://claude.com/contact-sales`.